**My MCP server already uses OAuth, so workload authorization grants should just work with it, shouldn't they?**

OAuth protection alone isn't enough. The server has to support workload authorization grants (WAG) specifically, and its documentation is where you confirm that. WAG is the Claude Managed Agents beta that lets an agent call an MCP server under its own identity, and server support is one of four prerequisites. The other three:

- Your organization has access to the beta, which you request at claude.com/form/workload-authorization-grants.
- You have an agent that declares that MCP server.
- You have permission to create vaults and credentials in the workspace where your agents run.